Six tabs are treated as essential in one Excel deliverable from Anthropic's equity-research plugin. Three hold the financial statements (Income Statement, Cash Flow Statement and Balance Sheet), and the other three are Revenue Model, Scenarios and DCF Inputs. The .xlsx file containing them is what Claude is instructed to produce in Task 2, the Financial Modeling task, of the initiating-coverage skill in the anthropics/financial-services GitHub repository.